**We're listing the settings that involve Anthropic directly, like response ratings and support access. What are those called in the API?**

The Compliance API's effective organization settings endpoint, GET `/v1/compliance/organizations/{organization_id}/settings`, has a boolean for each. `claude_ai_feedback_collection_enabled` reports whether members can rate Claude's responses and share that feedback with Anthropic. Administrators see it under the label "Rate chats", which looks nothing like the identifier.

For support access, read `claude_ai_ccr_support_sharing_enabled`. It reports whether the Anthropic support access setting for Claude Code sessions is on. Both values are the enforced state after all policies are applied, and that can differ from what is configured in the admin console.